Analysts and operators whose work revolves around documents and data have gained the same execution power that engineers gained in building software, according to Anthropic's guide "Claude for the financial industry." The product Anthropic credits for those analysts and operators is Claude Cowork. For engineers, the guide credits Claude Code with transforming software building, and it credits Claude with changing how teams get answers.